"What would I actually use this for?" a product designer asked after seeing a colleague work on slides with Claude. Her week included a page of workshop notes, a year-old onboarding deck, a pitch on Thursday, and a presentation a teammate had shared for feedback.

The listing for the Google Slides plugin in the Claude marketplace names uses that match each item. It describes the plugin as useful for turning notes into slides in an existing deck, refreshing an outdated presentation, tightening the narrative before a meeting, or reviewing slides that someone shared with the user. For her, that means the workshop notes could become slides in a deck she already has, the onboarding deck could be updated, the pitch could be tightened before Thursday, and the teammate's slides could be reviewed.